Restoring from backup took two minutes for a marina's berth-booking assistant, but the developer suspects that the certificate inside the restored files has expired since the copy was taken.

That can happen when `data/` is restored on a Claude Enterprise MCP tunnel running on Docker Compose. Check these cases in order and use the first that matches:

- With your own server certificate, copy in the current one.
- On an added host, copy the certificate from the first host.
- On the first host, run the renewal command.

The marina has a single machine, the first host, and doesn't use its own server certificate. From the deployment directory, the developer runs:

```bash
docker compose run --rm -T setup renew-cert --output=dir:/data --renew-before=720h
```

With the server certificate updated, the remaining step is to create both containers again.